`page.Items` exposes the results on the current page of a Claude API list in the Anthropic C# SDK, and it is the starting point for manual pagination. `page.HasNext()` reports whether a further page exists, and the awaited `page.Next()` retrieves it. Use these members when the code should decide for itself when to request the next page.

```csharp
var page = await client.Messages.Batches.List();
while (true)
{
    foreach (var item in page.Items)
    {
        Console.WriteLine(item);
    }
    if (!page.HasNext())
    {
        break;
    }
    page = await page.Next();
}
```